**Q:** Using the `pptx` skill from Go. For turn two I planned to send `OfString` with the container id, the way I do for plain code execution. Good?

**A:** That pattern is for requests with no skills. When Agent Skills are loaded, the follow-up in the Anthropic Go SDK stays on `OfContainers`: its `anthropic.ContainerParams` repeats the same `Skills`, and you attach the id afterward.

```go
next.Container = anthropic.MessageCreateParamsContainerUnion{
    OfContainers: &anthropic.ContainerParams{Skills: skills},
}
if response.Container.ID != "" {
    next.Container.OfContainers.ID = anthropic.String(response.Container.ID)
}
```

`next` is the `anthropic.MessageNewParams` for the second call, and `skills` is the slice from the first. The `if` matters: `response.Container.ID` is `""` whenever the response has no container, so only copy it when it holds a value. Keep the code execution tool in `Tools` too.